**An employee in two groups gets the wrong setting**

Elena is in both the Finance group and the Managers group at a wholesale distributor. Each group has a permission policy, meaning its own Claude Desktop 3P settings, and both policies set the same setting. She receives the Managers value, but the administrator wants the Finance value to win.

The Enterprise Admin Console ranks permission policies in the order shown on the page, found at **Organization settings > People > Permission policies**. To change the ranking, an administrator drags the policies into a new order.

For most settings, a user with several policies gets the value from the highest-ranked policy that sets it, or else from the organization-wide settings. Dragging Finance so that it outranks Managers gives Elena the Finance value. Some settings combine differently: for managed MCP servers, a user gets every server that any of their policies selects.